A librarian in Seoul who runs technology classes notices that some visitors talk to chatbots for hours while others have never tried one, and she wonders whether anyone has described this split. Anthropic's case study on WRTN, a consumer AI aggregator in South Korea and Japan, did.

It described hyper-advanced users who spent hundreds of dollars weekly on AI, chatting with AI characters for hours through open-source clients and their own API keys. At the other end were many people, particularly those over 40, who were unfamiliar with AI. Djay Lee, WRTN's CPO and co-founder, put it this way: "There's a big gap between early adopters who are really into this technology and the masses who don't know how to use it properly. We focus on bridging that gap." WRTN does so by making sophisticated AI accessible to everyday users.